**Q: A colleague told me that `/new-sdk-app` finishes by showing how to extend the agent, including subagents. Is that right?**

Yes. `/new-sdk-app` is the command in the Agent SDK Development Plugin (`agent-sdk-dev`, in the `anthropics/claude-plugins-official` repository) that creates a new Claude Agent SDK application. When setup is complete and verified, it tells Claude to give the user a getting-started guide, and the guide's last part is a list of common next steps. There are four:

1. How to customize the system prompt
2. How to add custom tools via MCP
3. How to configure permissions
4. How to create subagents

These follow the guide's instructions for setting the API key and running the agent, and its links to the SDK references.